Far fewer tokens are spent describing what a subagent is doing when the description draws on short notes rather than the entire conversation. Claude Code 2.1.327 switched subagent progress summaries to that method. The change applies to terminal sessions running on Amazon Bedrock, Google Vertex AI or Microsoft Foundry, the three providers named for it.